Amazon Bedrock's `bedrock-mantle` and `bedrock-runtime` endpoints need separate attention in a migration to Claude Opus 5.6. The ID `global.anthropic.claude-opus-5-6` belongs to `bedrock-runtime`, which covers the `InvokeModel` and `Converse` APIs. Callers of `bedrock-mantle` should look for Claude Opus 5.6 among that endpoint's supported models and use `bedrock-runtime` if it is missing. Ahead of any endpoint change, confirm support for the features in use, such as token counting.